Claude for Financial Services is an Anthropic offering that layers expanded services over something Claude can already do, which is connect to financial data tools. Those connections run through connectors, found in the connector library in Claude's settings, for platforms such as S&P Global and Daloopa. Claude for Financial Services builds on that ability rather than stopping at it: the offering adds specialized Skills and expert implementation support to the data connections.